An admin who wants hooks enforced in Claude Desktop SSH sessions has to configure the remote machine, which is where Claude Code runs during such a session. An admin who wants to restrict where sessions may run configures each user's own computer instead. Both goals rely on the same feature, Claude Code's managed settings, and the place of deployment depends on the goal: the remote machine for hooks, users' computers for session limits.